**How `preserved-thinking-migration` proves its findings**

The `preserved-thinking-migration` workflow of `/claude-api` is specific to the harness it examines. It identifies which edits to already-sent content that particular harness makes, since such edits invalidate `thinking` blocks on preserved-thinking models like Claude Fable 5.2 and Claude Haiku 5.5. Each edit is confirmed with the Claude API's own response. Fixes are applied one at a time, and the API's response serves again as the proof that a fix took effect.